`client_id` is the only client authentication parameter that a public client sends when it uses signing in with Claude (beta). A public client doesn't include a client assertion. This has no effect on how it can deliver its authorization parameters: the standard authorization request, with parameters in the query string, and the pushed authorization request, with parameters in the body, are both available to it.